# Questions newcomers ask about plugins in Claude

**What is a plugin?**
It is a single package holding the skills and connectors that a role needs. Anthropic offers pre-built ones for roles like Sales, Finance, Legal, and Marketing, and each includes skills for workflows common in that role.

**I have just started using Claude. Where do I begin?**
Run `/setup-claude`. The command walks you through setting up your first plugin along with your connectors.

**Can I see what a plugin's skill will do before I rely on it?**
Yes. A plugin is a folder of instruction files written in plain text, so you can open any of them and read precisely what a skill is told to do.

**Why does the output of a pre-built plugin look generic?**
Its skills ship as generic templates. They begin to match your team's way of working after you customize the plugin, which rewrites them with your tools, your standards, and your reference material.

**What if my workflow is not covered by any pre-built plugin?**
Build a plugin from scratch. Customizing adapts skills that already exist in a plugin, while building from scratch is the route for workflows that the pre-built set does not cover.

**Does every skill have to live in a plugin?**
No. Skills and connectors both exist outside plugins as well. If you add a standalone skill, it is available in all of your sessions, with a plugin or without one.